Between site visits, a landscape gardener named Priya pulls out her iPhone to ask Claude about a drainage plan. She wants a different model for this question, but she sees no model name on the screen and assumes switching has to wait until she is at her computer.

Claude on iPhone lets her switch from the message box. She taps the model name there, and if the name isn't visible, she taps the message box first. Then she taps the model she wants, or taps "More models" for others. The same list holds the effort setting, which controls how much thinking Claude applies to a response: she taps "Effort" and chooses a level. Some models don't have effort levels, so that choice depends on which model she has picked.